A ticket titled "stop using fixed reasoning budgets" landed on the developer of a bicycle-fitting advisor built on Claude Sonnet 4.6, and she wants acceptance criteria before starting. The work is the Claude API migration from extended thinking (`"enabled"` with a budget, deprecated on this model) to adaptive thinking. It is done when six items are:

1. `budget_tokens` is removed and `thinking.type` is `"adaptive"`.
2. `output_config.effort` holds a level chosen from her own evaluations.
3. The `interleaved-thinking-2025-05-14` beta is deleted, since adaptive thinking includes thinking between tool calls.
4. Responses are read by block type and work with or without thinking.
5. `display` is set if the app shows thinking text; Claude 4.7 and later models return it empty until the value is `"summarized"`.
6. `max_tokens` is large enough for the thinking and the answer together.